A new hire at a solar-panel monitoring firm inherits a collector that pulls everything from Anthropic's Compliance API Activity Feed. Her manager asks whether it properly captures teammates' recorded statements about recommended security settings, and she has one afternoon to answer.

Changes to those statements (attestations) are Security posture activities, type `org_security_control_attestation_updated`. A collector reading the whole feed, with no `activity_types[]` filter excluding them, already receives them, so her review has two items.

1. **Unrecognized values.** The handler must pass through any `type` or field value that it does not know.
2. **Late activities.** One of these activities can become queryable with a `created_at` already in the past, and a collector that asks only for newer entries misses it. She adds a 4-hour look-back on every run and a 15-day look-back once a day, deduplicating on `id` because the runs overlap.